**Q: Downloads are switched off in our Claude Desktop on 3P config, yet Claude just saved a Gmail attachment without asking about it. Is that a bug?**

That is expected behavior. `mcpFileDownloadsEnabled` governs files that a managed `http` MCP server offers for download. Some tools instead return the file inside their own result, as a Gmail attachment or a Google Drive download does. Claude saves such a file even when `mcpFileDownloadsEnabled` is off, and it asks no separate question about the file.

The control for these files is the tool itself. Open the server's entry in `managedMcpServers` and find `toolPolicy`, which sets each tool to `allow`, `ask`, or `blocked`. Set the tool that returns the file to `ask` or `blocked`.